**Q: One of my users got two "your agent is waiting" notifications for the same thing. Can Managed Agents webhooks fire twice, and how do I spot a repeat?**

Yes, an endpoint may receive one event more than once. Each attempt for that event has the same top-level `event.id`, which is also the value of the `webhook-id` header. The ID identifies the event, not the delivery, so record the IDs you've handled and skip repeats.

Inside a Flask handler using the Python SDK, with `seen_event_ids` as your own set of processed IDs:

```python
event = client.beta.webhooks.unwrap(
    request.get_data(as_text=True),
    headers=dict(request.headers),
)
if event.id in seen_event_ids:
    return "", 204
seen_event_ids.add(event.id)
```

`unwrap()` verifies the signature and returns the parsed event, so the check runs on a verified ID.